A reader with an earnings update open in Word should be able to Ctrl+Click a document name under any chart or table and open the cited material directly. For that to work, each name is formatted as a blue, underlined hyperlink with display text instead of a plain text URL. Specific, clickable citations on every figure and table are mandatory under earnings-analysis, the skill in Anthropic's GitHub repository anthropics/financial-services that produces these reports.